After a rough release, Hana decides to measure how well automated review handles her team's web storefront. She expects to write a config file and a harness script first, and worries about redoing the setup next month.

She can skip the harness: she opens Claude Code in her terminal at the repository root and runs `/eval-builder` at the prompt:

```text
/eval-builder
```

Claude then takes her through building a test set of past pull requests, running an eval of `/code-review` on them, growing the set, and tuning `REVIEW.md`. When she runs the command again, Claude reuses the set she saved.

`/eval-builder` is in public beta and needs Claude Code v2.1.346 or later, a Claude subscription, telemetry left on and a full Git clone. Code review evals need a session model other than Claude Opus 5, such as Claude Opus 5.5.